**What the harness reads to decide when to dispatch an agent**

Deciding when to dispatch a Claude Code plugin agent depends on text that enters the context whenever the agent is registered. That text tells Claude the circumstances in which the agent should be triggered, and the harness relies on it to make the dispatch decision. For this reason the plugin-dev agent-development skill in anthropics/claude-plugins-official ranks it as the most critical of the agent's frontmatter fields. It is the required field named `description`.